An engineer at a note-taking startup has an app that works with a Zoom call's media as it happens, and she needs to change that app's state for a participant mid-call. Zoom's term here is Real-Time Media Streams, abbreviated RTMS. The REST API reference of the partner-built Zoom plugin for Claude, in `anthropics/knowledge-work-plugins`, lists the Zoom Meetings API operation that updates a participant's RTMS app status:

```
PATCH https://api.zoom.us/v2/live_meetings/{meetingId}/rtms_app/status
```

Its operation ID is `meetingRTMSStatusUpdate`. Although it is filed under the Meetings tag, the path starts with `/live_meetings/`, not `/meetings/`, followed by the meeting ID and `rtms_app/status`. The method is `PATCH`. The reference is meant for endpoint discovery, and it directs implementers to the Zoom API Hub operation page for the exact scopes before implementation.